Kenji built a research agent with web tools turned on, and sent it to a sandboxed environment. It never starts, and the dispatcher logs `this session's agent reaches the network outside its sandbox: ...`.

In the `openshell-policy/` demo of Anthropic's `claude-quickstarts` repository, the dispatcher refuses a session whose agent has web tools, MCP servers or sub-agents. Those routes reach the network outside the OpenShell sandbox, and the ceiling, the signed boundary that sandbox policies are proved inside, does not govern them. Kenji can turn them off on the agent, or, if he accepts that gap, set `profiles.<name>.outside_routes: true` for the profile.

A related refusal reads `profile ... does not list agent agent_...`. It appears when `profiles.<name>.agents` is set and this agent is not in it. He would add the agent's id there, or send its sessions to another environment.